Specialization keeps an AI agent focused and high quality, in the view of Aaron Dignan, VP of Product & AI at the personal finance app Rocket Money. Money by itself offers an almost endless scope, he said in an Anthropic Q&A, which makes declining to say yes to everything the discipline that matters. For that reason, Dignan said, the company will stay focused and put "real walls" around the definition of Rowan, its Claude-based assistant that users reach by text message.